A podcast studio uses Claude to draft show notes, and its developer prints scores, transcripts and crash messages to the terminal, where they scroll away. The eval layout used by the Claude API's `/claude-api build-eval` workflow gives each kind of output its own file on every run:

- `results.jsonl` has one JSON object per test case.
- `traces/<id>_rep<k>.json` has the full conversation for one case and one rep (a repeated run of that case).
- `errors.jsonl` is a sidecar for attempts that failed before producing a scorable output.

The default location for a first run is `.claude/hillclimb/<flow>/baseline/`. With this split, the developer reads scores in the results file, opens a trace to see why an episode's notes scored badly, and checks the errors file for attempts that never reached grading.